Test files, generated files and changes that predate the current session don't get their own rows at first when you review changes in Claude Code's fullscreen rendering. The first two kinds are skipped and the older changes are folded into a single bottom line, and a click on either count line reveals them. If the list outgrows its space, move through it with `Ctrl+Up`/`Ctrl+Down` or `Alt+Up`/`Alt+Down`. Clicking a row takes you to that file, and the mouse wheel scrolls the whole view, which is the diff panel that `/diff` opens in v2.1.287 or later.